Input hygiene is one of the free-win cost levers on the Claude API, meaning it lowers spend without lowering output quality. Its savings ceiling is a share of input spend: the portion going to reference material, tool schemas or oversized media that the hygiene levers would either remove from requests or defer. Input that would remain in the request after those changes is not counted. The resulting share is used to rank input hygiene against other levers such as caching and batching.